In an `Anthropic::BaseTool` subclass, the `call` method gets one argument, `input`, whose fields are read as methods: a field declared as `:a` is `input.a`. The Claude API Ruby SDK's beta tool runner invokes `call` when Claude uses the tool and sends the returned string back. Numbers are therefore converted with `.to_s`, and structured data is serialized with `JSON.generate`.

```ruby
# A numeric result
def call(input)
  (input.a + input.b).to_s
end

# A structured result
def call(input)
  JSON.generate({temperature: "20°C", condition: "Sunny"})
end
```